Devin, Cognition's AI software engineer, had seen usage rise at least 7x "since late last year," co-founder and CPO Walden Yan estimated in a Q&A with Anthropic. Asked what was driving enterprise growth, he gave two partial causes. One was new use cases like debugging and security scanning. The other was greater long-horizon consistency, which means people can let the agents run for longer and trust them.